An Owner on the Enterprise plan who wants other members to run Code Review, PR Steward, and Claude Approvals across every repository can give them the **Claude Ship Admin** permission. It covers setup, ongoing management, and viewing analytics for those three GitHub pull request agents, which together make up Claude Ship. Two spending controls stay outside it: adding usage credits and changing the organization's spend limits aren't possible with this permission.